**Logging rate limit info and a request id together**

*I'm writing one log line per Claude call in a .NET worker, and I want two things in it: the rate limit status and an id for the request. What names am I looking for in the Anthropic C# SDK?*

Both come from the raw HTTP response, which you get by calling `client.WithRawResponse.Messages.Create(...)`. Rate limit headers follow the pattern `anthropic-ratelimit-*`, and `anthropic-ratelimit-requests-remaining` is one of them. The request id needs no header lookup, because the response exposes it as `RequestID`.

```csharp
using var response = await client.WithRawResponse.Messages.Create(new MessageCreateParams
{
    Model = "claude-opus-5-6",
    MaxTokens = 1024,
    Messages = [new UserMessageParam { Content = "Hello" }],
});

if (response.TryGetHeaderValues("anthropic-ratelimit-requests-remaining", out var values))
{
    Console.WriteLine($"{response.RequestID}: {string.Join(", ", values)}");
}
```